# Troubleshooting: Claude's Microsoft 365 connector can't find or open something

**A notebook appears in search results, but reading it fails with "mime type 'application/msonenote' is not allowed".**
The item is a OneNote notebook, and the connector doesn't support OneNote. Work or school accounts see notebooks listed in results even though Claude can't read them. Export the pages or sections you need to Word or PDF in the same library, then ask Claude about the exported files.

**An email you remember is missing from results.**
Check where the message lives. Claude covers all folders of your primary Outlook mailbox, and that includes the folder named Archive. The Online Archive, also called the In-Place Archive, is a separate mailbox that Claude doesn't search. If a retention policy moved the message there, either move it back into a primary mailbox folder, or open it in Outlook and paste the content into the chat.

**You need messages from a team inbox or a colleague's mailbox.**
This works with a work or school account only, and only for a shared mailbox or another person's mailbox where you hold delegate access in Microsoft 365. Put the mailbox's email address in the request: "Search support@example.com for messages about the renewal". When your access extends to the inbox and not the whole mailbox, the inbox is what Claude searches.

**A request fails with a permission error although your organization approved the connector.**
The approval may be older than a permission Anthropic added later. Requests that depend on the newer permission fail with this error. Send an Owner of your Claude organization or your Microsoft administrator the steps to approve added permissions.